**Q: My unfinished Resumable Messages turn has some `tool_use` blocks in it and I'm continuing with a new user message because I have no token. What do I do about those calls? One of these turns ended in a refusal.**

Answer each call. When you prepare a turn for a new message under Resumable Messages (beta, Claude Platform), every `tool_use` block needs a matching `tool_result`, and those results go at the start of the `user` message. Skipped calls are the exception and need no result.

Treat the refused turn differently. After a refusal, do not run the calls at all. You still include a `tool_result` for each call that isn't skipped, but you send error results in place of real tool output.